`max_retries=0` (Python SDK naming) on the first Claude fast mode request has one intended effect and one side effect. The intended effect is that a rate limit error fails immediately, letting the application retry at standard speed without `speed: "fast"`. The side effect is that the Anthropic SDK also stops retrying other transient failures, namely overloaded errors and internal server errors. Resending after those becomes the application's job.